**Q: I assumed every MCP extension was just its own standalone project. Isn't that how it works?**

SEP-2133, the Model Context Protocol proposal on extensions created 2025-01-21, chose a different model. An extension is an optional addition to the specification that defines capabilities beyond the core protocol, and the SEP groups extensions into extension repositories instead of leaving each one individual and independent. Its stated reason is that a repository forms a natural group with a natural governance structure, in which the repository maintainers can enforce structure and conformity on the extensions it holds.

SEP-2133 is Final and preserved as the design that was accepted. Later protocol changes appear in the current MCP specification and changelog.